`ANTHROPIC_API_KEY` and `ANTHROPIC_AUTH_TOKEN`, when either is exported in the environment, win over every credential profile for the Anthropic Terraform provider (`anthropics/anthropic`, beta) on the Claude API. The override is silent, so nothing signals that the profile was passed over. The exception is a provider block that sets `profile` itself, as this one does for a profile named `admin`:

```hcl
variable "organization_id" {
  type = string
}

provider "anthropic" {
  organization_id = var.organization_id
  profile         = "admin"
}
```